**Claude Tag's guest check applies from other conversations too**

The guest check in Claude Tag, the Claude app for Slack, covers more than mentions inside a channel. It also refuses requests made from another conversation that target a shared channel whose membership Claude can't verify, such as asking Claude to post a message there. The refusal ends with "shared across multiple workspaces and Claude can't verify whether it includes guests". This happens when **How should Claude work in channels with guests** is set to **Restrict** for the target channel's scope.